**From the deployment directory to a verified Compose tunnel**

Start in the deployment directory of the install when you want to know if a Claude Enterprise MCP tunnel on Docker Compose connects after its traffic was sent through a forward proxy. From there, you need the tunnel client's log reduced to two patterns: `relay authenticated`, which signals an accepted connect token and should list your route names, and `at capacity`, which should be missing. The command that prints the log and filters it is the following:

```bash
docker compose logs tunnel-client | grep -E "relay authenticated|at capacity"
```